**The Remote Control folder picker at claude.ai/code**

The Remote Control folder picker was added for new sessions at claude.ai/code in the Claude Code 2.1.339 release of December 7, 2026. It lets a new session start in a subfolder of the folder where this command runs:

```
claude remote-control
```

The picker requires Claude Code v2.1.334 or later.